LogD and pKa are the two physicochemical properties that Inductive Bio's MCP server for Claude has models for. LogD is a measure of lipophilicity, while pKa describes acid/base ionization. Inductive Bio's listing in the Claude marketplace calls the pair "key drivers of solubility and permeability" for a molecule.